Getting an existing user from your site to your connector takes one extra link, because a sign-in to your product, even one through Claude (a beta service on Claude Platform), leaves Claude without the connector. Take the pattern `https://claude.ai/directory/connectors/SLUG`, substitute the slug of your directory listing for `SLUG`, and place the result on the page that follows sign-in. The button that carries this link is labeled **Connect to Claude**.